Stress scenarios in a household drift analysis are ordered worst first, with each impact shown as a fraction and in currency, and they represent hypothetical shocks on current holdings rather than a forecast. Relative risk is never derived by subtracting two volatilities; it is the active leg that the analytics platform returned. The closest model, listed with name, equity split, risk profile and link, is the platform's match and does not say the household's split is right. These three separately omittable items form Risk & Scenario Analysis in the drift-analysis template of the portfolio-rebalance-review skill, in Anthropic's Claude for Financial Advisors plugin.